To see that an organization applied to a verification program, and which program it was, read Anthropic's Compliance API activity feed at `GET /v1/compliance/activities`. The application is logged as its own activity, and the program is identified by a string in `program_slug`. The activity that carries this information has the type `verification_program_application_created`.